**Q: I've got a Claude prompt template that just takes a user's question. What am I supposed to test it with?**

You test it with an evaluation dataset, a set of sample inputs that get merged into the prompt. Creating one is step 2 of the prompt evaluation workflow in the Claude Academy course "Claude with Google Cloud's Vertex AI". Consider this Python template:

```python
prompt = f"""
Please answer the user's question:

{question}
"""
```

Its only input is the user's question, so the dataset is a collection of different questions. The course uses three:

- What's 2+2?
- How do I make oatmeal?
- How far away is the Moon?

Each one fills `{question}` to produce a complete prompt that is then sent to Claude.